CMEK coverage for Claude Managed Agents (beta) on Claude Platform puts the following under the customer's key:

* agent configurations, environments, and webhooks
* sessions and their events
* memory stores (beta), with their memories and memory versions
* dreams (research preview)

CMEK stands for customer-managed encryption keys. Vault credential values are the exception. These values, such as OAuth tokens and client secrets, are encrypted with Anthropic's key, and they're write-only, so API responses never return them.